"Important Notes" is the closing block of the example batch content moderation prompt for the Claude API, a prompt that holds multiple user messages and requests a JSON reply. It contains three instructions:

```
Important Notes:
- Remember to analyze every message for a violation.
- Select any number of violations that reasonably apply.
- Do not include markdown formatting or code fences in your response.
```

The first asks Claude to cover the whole batch, the second leaves the count of violations open, and the third governs the reply's formatting.